**Q: I came across something called Deal Desk in Anthropic's GitHub. Is it a product I can use for real deal research?**

No. Deal Desk is workshop sample code. It lives in the `production-ready-agent/` folder of the `anthropics/cwc-workshops` repository, which collects materials from Anthropic-run Code with Claude workshops. The app is a chat-first UI placed over a multi-agent M&A (mergers and acquisitions) research team, and it is built on the Claude Managed Agents API. Every company and financial figure in it is fictitious. The code is also not maintained, and the repository does not accept contributions, so treat it as teaching material for building on Managed Agents.